Before a conversation with his wife about their finances, a retired airline mechanic named Devon wants a few answers: what he holds, how much is in the account, whether he is up or down, and which orders are still waiting to fill. He also wants a current price on one stock and a look at how it has moved in the past.

His account is with Interactive Brokers, so the Interactive Brokers (IBKR) integration for Claude covers each question. Once the account is connected, a user can ask Claude about positions, balances, P&L (profit and loss), allocations and open orders. The same integration handles market information: a user can request real-time quotes and historical market data.

Devon asks in everyday language, for instance "What are my open orders?" or "How is my portfolio allocated?", and then requests the quote and the price history.